**Q: When is the claude-automation-recommender skill supposed to suggest installing a plugin at all?**

Its plugins reference, in the claude-code-setup plugin of anthropics/claude-plugins-official, tells Claude to recommend plugin installation in four situations. The first is a user who wants to install Claude Code automations from Anthropic's official repository or another shared marketplace. The second is a user who needs multiple related capabilities, which fits the definition of a plugin as an installable collection of skills, commands, agents and hooks. The third is a team that wants standardized workflows. The fourth is a first-time Claude Code setup. Plugins recommended in these cases are installed with `/plugin install <plugin-name>`.